**Tier 1 (Docker) for hosting a Claude Agent SDK agent**

Tier 1, Docker, is the first of three hosting tiers (Docker, Modal, Kubernetes) in the Claude Cookbook notebook "Hosting your agent", which deploys a Python Claude Agent SDK agent. It gives you a container on a machine you control, and you operate that one Docker host. Compose restarts the container, and a bind mount keeps `/data`, where sessions persist. Pick it for the dev loop, internal tools, single-tenant apps, and cron or batch jobs, provided you can restart it by hand and nobody outside your network calls it. Move up once someone outside that machine needs a URL or manual restarts become unacceptable.